A support manager wants an AI agent to sort incoming tickets around the clock and asks whether it should run under a staff member's login. Jason Clinton's CISO guide to agentic AI describes another option at one end of its agentic identity spectrum: the system service account. Clinton, Anthropic's Deputy CISO, defines it as a self-contained, single-purpose, least-privilege identity that does exactly one thing for the business, with no human identity attached. A ticket triage agent is one of his examples. The others are an incident-response agent, an autonomous code reviewer and Claude Tag, Anthropic's shared workspace agent. Such an account avoids the middle of the spectrum, where an agent carries someone's delegated identity into unwatched systems and accountability gets ambiguous.